**`"auto_install"` compared with `"required"`**

`"auto_install"` and `"required"` are `installationPreference` values for a plugin marketplace in Claude Desktop on 3P. Under `"auto_install"`, every plugin installs automatically, including plugins added later, and one that a user uninstalls stays uninstalled. Under `"required"`, every plugin installs automatically and users can neither uninstall nor disable it. With either value, a plugin whose archive lacks a `sha256` is left out. Some marketplaces act as `"available"` until they have a pin: a full commit SHA in `ref`, or `manifestSha256` for a `url` marketplace.